Anthropic's forward deployed engineering (FDE) playbook says a company needs to define its AI strategy and its expected place in the AI ecosystem before it prioritizes agent use cases. Successful programs, it says, start with a clear ambition and alignment between company leadership and the transformation office. Ambition shapes which use cases get priority and how close to the frontier they are. Pace shapes the approach, which can be transforming the organization piece by piece, transforming several places at once, or spinning up a mirror of the organization built from the ground up in an AI-native way.